# Writing tools whose reader is a program

When a tool is called directly, its result enters Claude's context. With programmatic tool calling on Claude Platform (code execution tool version `code_execution_20260120` or later), the result goes to a script that Claude wrote, and only the script's final output reaches the context. Filtering, aggregation and other transformations happen in code and use no model tokens, and several calls share one execution instead of taking separate model turns. Calling 10 tools directly takes roughly 10 times the tokens of calling them from code and returning a summary.

This change of reader shapes how a tool should be built. Consider a script of this kind:

```python
path = "/tmp/example.txt"
file_info = json.loads(await get_file_info({"path": path}))
if file_info["size"] < 10000:
    content = await read_full_file({"path": path})
else:
    content = await read_file_summary({"path": path})
print(content)
```

The expression `file_info["size"]` works only if `get_file_info` returns JSON with a numeric `size` field. Claude deserializes results in code, so the tool description should spell out the JSON structure and each field's type. Machine-readable formats such as JSON suit this processing best, and a response limited to the necessary data keeps processing overhead low.

The transport is textual. A `tool_result` that answers a programmatic call carries either a string or `text` blocks as its `content`. Images, documents and all other block types are rejected, so `read_full_file` cannot reply with a document block.

Text is not automatically harmless. Results of user-defined tools arrive as strings with arbitrary content, and that content may include code snippets or executable commands that the execution environment might process. A tool that relays external data or accepts user input creates a code injection risk if its output is interpreted or run as code, so validate such results before use.